A yoga instructor has written a 40-second introduction for her online course and asks Claude to turn it into a video of a presenter speaking. She wonders whether it will come out as one continuous generation.

Under the `quickdesign` skill, which guides Claude's use of the `quickdesign` media CLI, her request counts as a multi-segment promo or explainer: a video built from several separately generated clips. The skill gives two triggers. The first is total speech longer than 15 seconds, because 15 seconds is the cap for a single Seedance segment. Her 40 seconds is well past that limit.

The second trigger has nothing to do with length. If she had a short script but wanted angle cuts or framing progression, the skill would also treat the job as multi-segment work.